**Can a saved cursor survive when the user changes table settings?**

*Our dashboard lists Claude Managed Agents resources and has a page-size dropdown, some filters and an ascending/descending toggle. Which controls force me to throw away the cursor?*

Only the sort toggle does. On Claude Managed Agents (beta) list endpoints that support sorting, the `order` query parameter accepts `asc` or `desc`. Each cursor (the opaque `next_page` or `prev_page` value you send as `page`) encodes the `order` of the request that produced it. Sending a cursor from an `asc` request along with `order=desc` gets you a 400.

When the user flips the toggle, drop the cursor and request the list again without `page`. The page-size dropdown (`limit`) and the filters are free to change between paginated requests.